The maintainers of an open-source chess-commentary generator are moving a check from their laptops into the continuous integration (CI) pipeline. The check sends one message to the Claude API with `curl`. On a laptop it authenticates with the maintainer's sign-in from `ant`, the Claude Platform command-line tool, and a contributor proposes copying that approach into the pipeline.

Claude Platform has a separate method for each setting. In CI, the method to use is Workload Identity Federation. Credentials created by `ant auth login` are for calls made with `curl` or another HTTP client outside CI.

The laptop version of the check can therefore stay as it is, sending the output of `ant auth print-credentials --access-token` as a bearer token:

```bash
-H "Authorization: Bearer $(ant auth print-credentials --access-token)"
```

The pipeline version should authenticate through Workload Identity Federation.